Kwame, a systems engineer, reorganizes staff groups in his company's login system. The next day, every person who manages the company's Claude Enterprise plan and Claude Console organization has lost admin access, and he wants to know how that is possible.

With single sign-on (SSO), all Owners and Admins can be locked out together. Three example causes are:

- an expired signing certificate (SAML) or client secret (OpenID Connect);
- a change of Identity Provider (IdP), the system employees log in through;
- a group mapping, which assigns roles from IdP group membership, that removed the administrators.

Kwame's reorganization points to the third. Recovery goes through Anthropic Support, contacted from an Owner's or Primary Owner's email address. To avoid the expiry case, note the certificate's or secret's expiry date in the IdP and rotate it ahead of time.